**Q: RPM and TPM on the Claude API: what do they stand for?**

RPM is requests per minute, and TPM is tokens per minute. These are the two measures behind the Claude API's rate limits. Each usage tier (the level of limits that your organization is placed on automatically) sets a maximum for both.

RPM counts how many calls you make, and TPM counts how many tokens those calls involve, so a few very large requests and many tiny ones press against different ceilings. To count the tokens in a message before you send it, use the Token Counting API (`POST /v1/messages/count_tokens`), which helps you manage costs and rate limits. Neither measure is the spend limit, which is a separate monthly maximum on cost.